Some results in a vintage-guitar marketplace's weekly batch of price research come back unfinished: Claude searched several times and then stopped without a valuation. Those results carry `stop_reason: "pause_turn"`.

When a Claude API request uses server tools such as web search, the API runs the calls in its own agentic loop. Inside a batch, that loop works as it does for a synchronous request, except that the per-turn iteration limit is higher. Reaching the limit ends the response with `pause_turn`. To pick the work up again, submit a follow-up request containing the returned content as the assistant message, built like this in Python:

```python
messages = [
    {"role": "user", "content": original_prompt},
    {"role": "assistant", "content": paused_content},
]
```

Requests that enable Resumable Messages, a beta feature, continue differently: put the continuation in a later batch, and send the result's resumption token along with the paused content.